**Rails initializer fails on boot: "Pass at most one of". What do I change?**

```ruby
Anthropic::Client.new(api_key: api_key, auth_token: auth_token)
```

Remove one argument. In the Anthropic Ruby SDK release for Claude API version `2026-10-21`, that call raises `ArgumentError`:

```text
Pass at most one of `api_key:`, `auth_token:`, `credentials:`, or `config:`. Received `api_key:`, `auth_token:`.
```

Earlier versions raised only when `credentials:` came with `config:`. For your call they sent the key and ignored the token, so this line keeps the old result:

```ruby
Anthropic::Client.new(api_key: api_key)
```

A `nil` argument counts as not passed, so the original line is fine when only one of the two values is non-`nil`. The platform clients keep their own rules.